**Q: We run catalog ads on TikTok and also sell through TikTok Shop. Does TikTok Ads Optimizer - Automations.app lump those together in an audit?**

It does not. The plugin, listed in the Claude marketplace on claude.com, includes a skill named `tiktok-ads-catalog-commerce` for this area. According to the listing, the skill audits TikTok web/app Catalog Ads and eligible TikTok Shop campaigns without conflating their workflows, so the two kinds of campaign are kept distinct. One condition applies on the Shop side: the description covers eligible TikTok Shop campaigns, not every Shop campaign. The skill is one of 11 read-only agent skills in TikTok Ads Optimizer - Automations.app.